`customer-inquiry-intake` in Claude for Manufacturing tells Claude how to handle a plant that has no capability profile, which is the description of materials, processes, size envelope, tolerances and certifications gathered during `onboarding`. The bid/no-bid recommendation is then constraint-free, and it must say so. Manufacturability cannot have been checked against a profile that the skill did not have. The skill adds that an unqualified "bid" that never ran the check reads exactly like one that passed it.